An Admin API call on Claude Platform on AWS can go out without naming a workspace, whereas uploading a file, creating a message, or calling the Models API or Claude Managed Agents endpoints cannot. Those inference and resource requests have to say which workspace they target, and they do so in the `anthropic-workspace-id` header. Beyond that header, only the base URL and the way you authenticate differ from the first-party Claude API, whose endpoints Claude Platform on AWS reuses.